**Q: I'm about to start using Claude through Amazon Bedrock. Is there a structured course for that, and what would it teach me?**

Yes. Claude Academy, at academy.claude.com, has a course named "Claude with Amazon Bedrock". After a course introduction with an overview of Claude models, it moves through eight topic modules:

- Working with the API
- Prompt evaluations
- Prompt engineering
- Tool use
- Retrieval Augmented Generation
- Features of Claude
- Model Context Protocol
- Agents

The API module has lessons such as making a request, multi-turn conversations, system prompts, temperature, streaming and structured data. The module on features of Claude takes up extended thinking, image support, PDF support, citations and prompt caching.